**Why a Claude Enterprise organization may show Chat and Chat + Claude Code seats**

Seeing Chat and Chat + Claude Code seat types in Organization settings > Members can mean that a Claude Enterprise organization was provisioned before the transition to the single Enterprise seat. It can also reflect a standing exception: one kind of organization is provisioned with these two separate seat types and cannot use the single Enterprise seat billing model. That kind is the HIPAA-ready Enterprise organization.